A mid-conversation system message in the Claude API, meaning an operator instruction sent with `role: "system"` inside `messages`, has a rule about what precedes it. The entry directly before it must be a `role: "user"` message, or an `assistant` message that ends in server-tool use. It cannot occupy `messages[0]`, so the initial prompt belongs in the top-level `system` field. A second rule covers the other side: it must be the last entry or be followed by an `assistant` turn. These messages work only on supporting models and platforms, and Claude Sonnet 5 is not among them.